To keep the intent of each change visible and to leave room for discussion, the Model Context Protocol (MCP) project asks even its most senior members to avoid editing repositories directly. A Core Maintainer has admin access to all MCP repositories, for example, yet goes through the same pull-request workflow as an outside contributor. This expectation of following the external contribution process applies to all three maintainer roles: Maintainers, Core Maintainers and Lead Maintainers.